**Support thread: "My Managed Agents session has vanished"**

**Customer:** Our tool creates a Claude Managed Agents session and prints `https://platform.claude.com/workspaces/default/agents/sessions/` followed by the session ID. The Anthropic Console answers "Session not found". Did the session crash?

**Support:** Check whether it exists before assuming that. With the `ant` CLI, run:

```sh
ant beta:sessions list --transform '{id,title,status,created_at}' --format jsonl
```

You get JSONL containing the ID, title, status and creation time of each session. The list operation is paginated, so one page may not hold them all.

**Customer:** It's there, and the status says `idle`.

**Support:** Then it is alive. A session is a running agent instance inside an environment, and `status` is always `idle`, `running`, `rescheduling` or `terminated`. `idle` means the agent has stopped working and is waiting for input. Which workspace owns your API key?

**Customer:** One we created for the research team.

**Support:** That explains it. The word `default` in the URL is valid only for a key in your organization's Default workspace. Your link sent the Console looking in the wrong place, and it does not redirect on its own. Press **Search workspaces** on that error page and it will locate the session.

**Customer:** Can we use a URL without the workspace, or pull the workspace from the API response?

**Support:** No to both. The Console offers no workspace-agnostic route to a session, and the session response has no workspace field. Copy the research workspace's ID from the Console URL bar, keep it as a config value next to the API key, and put it where `default` is now.